When a laptop is offline, or a proxy blocks outgoing requests, Claude Code may be unable to contact the feature-flag service. That service tells it whether your account has Remote Control, which lets you continue a local session from a phone or browser. Without an answer from the service, Claude Code reports "Couldn't verify Remote Control eligibility". Trying again after the network is available is the fix, and `claude doctor` shows more about the failure.